The runbook at a warehouse-robotics company has three steps for bringing its own encryption key to Claude: register the key, confirm that it works, then connect it to the project. The engineer following it on Claude Platform on AWS can't find any call for the middle step and is about to write a home-made check.

The feature is customer-managed encryption keys (CMEK), handled through the Admin API's external-key endpoints, which do work on Claude Platform on AWS. That platform has no external-key validate endpoint. A key is validated at the moment it is attached to a workspace, so steps two and three are the same action and the runbook shrinks to register, then attach.

The API calls are signed with AWS credentials and go through Amazon's gateway. Alternatively, keys can be registered and attached in the Claude Console.